**Desktop notifications from a Claude Code session reached over SSH**

When you use Claude Code over SSH from Ghostty, Kitty, or iTerm2, without tmux, the desktop notification can still reach you. What to configure depends on the version. From Claude Code v2.1.326 on, leave the `preferredNotifChannel` setting alone so it stays at `"auto"`, its default. On older versions, name the terminal with `"ghostty"`, `"kitty"`, or `"iterm2"`, and make that change on the machine where Claude Code runs. In iTerm2, alert forwarding has to be switched on too. An older installation used from Ghostty would have:

```json
{
  "preferredNotifChannel": "ghostty"
}
```